**Correct federation setup, wrong credential in use**

Python SDK code in a Linked billing integration (beta, Claude API) can build its client with no arguments:

```python
client = anthropic.Anthropic()
```

The operator service account's federation settings come from environment variables, with the federation JWT's file given in `ANTHROPIC_IDENTITY_TOKEN_FILE`. Those settings can be right and still lose out if the environment also holds an API key or access token. The variables responsible are `ANTHROPIC_API_KEY` and `ANTHROPIC_AUTH_TOKEN`; either one wins over federation for SDK and CLI code, so both should be unset there.